Porting a ski-resort app from Swift to Kotlin is the job of an agent on Claude Opus 4.8. Its developer heard that this model has a stronger setting for coding and assumed that the API would pick it automatically for code.

It won't. Effort, which controls how many tokens Claude spends, defaults to `high` on both Claude Opus 4.8 and Claude Opus 4.7. The recommended start for coding and agentic use on either model is `xhigh`, so the request has to name it; whatever value is passed overrides the default. In Python:

```python
response = client.messages.create(
    model="claude-opus-4-8",
    max_tokens=4096,
    messages=[{"role": "user", "content": "Port this Swift struct to Kotlin: ..."}],
    output_config={"effort": "xhigh"},
)
```

A real agent run at `xhigh` needs a large `max_tokens`, with 64k tokens a reasonable start. The effort guidance for Opus 4.7 applies to Opus 4.8 too.